**Halfway through changing a redirect URI on our live Linked billing app, and the domain won't flip to Proven. Do I have to leave this dialog open all weekend?**

Close it. A domain that still reads **Not proven** means the DNS change hasn't taken effect, which can take up to 48 hours. For a Linked billing app (Claude Platform OAuth, in beta), come back later and make the same edit again. If you had been publishing instead, you would publish again. The Claude Console gives you the same TXT record until it expires, which happens 30 days after the Console first displayed it. If **Check** says that the record has expired, click **Get a new record** and add the new record where you manage your domain's DNS.